**Q: Filling in a `build.gradle.kts` and a Go module for the same project, both calling Claude on Google Cloud. What are the exact coordinates?**

Each language takes two pieces for Claude Models on Google Cloud (Google managed). Java connects through `VertexBackend` and needs both of these Gradle lines:

```kotlin
implementation("com.anthropic:anthropic-java:3.27.0")
implementation("com.anthropic:anthropic-java-vertex:3.27.0")
```

If the Java build ever moves to Maven, the values carry over: group `com.anthropic`, artifacts `anthropic-java` and `anthropic-java-vertex`, version `3.27.0` for each.

Go connects through `vertex.WithGoogleAuth()`. Fetch the SDK and its `vertex` path:

```bash
go get github.com/anthropics/anthropic-sdk-go/v2
go get github.com/anthropics/anthropic-sdk-go/v2/vertex
```

In both languages, the SDK client authenticates with Application Default Credentials.